The task at hand decides which level of the Zoom Video SDK for Web hierarchy to use, according to the Zoom plugin's singleton hierarchy guide. Reading participant info such as `user.displayName` or `user.bVideoOn` belongs to Level 3. Operating on media with `stream.startVideo()` or `stream.attachVideo()`, or calling a feature client as in `chatClient.send(...)`, is Level 2 work. Managing the session lifecycle with `client.join(...)` and fetching clients with `client.getChatClient()` happen at Level 1. Checking compatibility before SDK init, through `ZoomVideo.checkSystemRequirements()`, is the job of Level 0.